An iPhone developer working on a recipe app asks Claude Code to fix a cramped layout. After every edit he switches to another window, compiles the app, runs it on a virtual phone and types a description of what he sees.

Claude Desktop v1.24012.0 (2026-07-21) shortened that loop by adding iOS Simulator support to Code. Claude Code can build the iOS app, launch the simulator and verify the result without leaving the session. He can therefore ask for the fix and the check together: "Widen the ingredient rows, build the app, and verify the screen in the simulator."

That release also added an iOS Simulator button to the session titlebar. The button appears when the agent launches an app in the simulator, and it reopens the simulator pane in one click if he has closed it.